**Comparison: agents and sessions in Claude Managed Agents (Java SDK)**

Two objects are involved in the smallest Managed Agents program, and they are created in a fixed order: the agent first, then a session that points to it.

| | Agent | Session |
|---|---|---|
| Created with | `client.beta().agents().create(...)` | `client.beta().sessions().create(...)` |
| Parameters | `AgentCreateParams` | `SessionCreateParams` |
| Order | First | Second |
| Content | Name, model, system prompt, tools | Agent reference, environment ID, title |

An agent is reusable and versioned, so one agent can be referenced by many later sessions. A session needs an existing agent and an existing environment, and it identifies them by ID.

Versioning shows up in how the session names its agent. `BetaManagedAgentsAgentParams` carries the ID together with the version, and the built object is handed to `.agent(...)`:

```java
var session = client.beta().sessions().create(SessionCreateParams.builder()
    .agent(BetaManagedAgentsAgentParams.builder()
        .id(agent.id())
        .version(agent.version())
        .build())
    .environmentId(environment.id())
    .title("Quickstart session")
    .build());
```

The `.agent(...)` method also accepts the plain `agent.id()`.

Traces are looked up by session ID:

```java
System.out.println("https://platform.claude.com/workspaces/default/agents/sessions/" + session.id());
```

That address assumes that the API key belongs to the Default workspace. If the key belongs to another workspace, replace `default` in the path with the ID of that workspace.